An IT technician inherits a Mac that will run a helpdesk agent with saved notes, and can't tell whether a colleague already edited its system link file. A Claude Managed Agents (beta, Claude API) self-hosted worker needs `/mnt/memory` for memory stores, and macOS gets `/mnt` from a line in `/etc/synthetic.conf`.

Inspect first with `cat -et /etc/synthetic.conf`, which shows tabs as `^I` and line ends as `$`:

- If `mnt^ISystem/Volumes/Data/mnt$` appears, the step is done.
- If another line starts with `mnt`, stop, because something else defines `/mnt`.
- If the last line lacks `$`, run `echo | sudo tee -a /etc/synthetic.conf`, then add the line.
- Otherwise, including an empty or missing file, add the line.

```bash
printf 'mnt\tSystem/Volumes/Data/mnt\n' | sudo tee -a /etc/synthetic.conf
```

The `\t` writes the tab required between the two columns. Run the command once only, since each run appends another line.